Counts, densities and viability from a cell counter each get a separate Allotrope Simple Model (ASM) field. `viable_cell_count` receives the instrument's Viable cells field, and `total_cell_count` receives Cell count. `total_cell_density` and `viable_cell_density` take Total (x10^6) cells/mL and Viable (x10^6) cells/mL respectively, and `viability` takes Viability (%). For identity and timing, `analyst` holds Analysis by, `measurement_time` holds Analysis date/time and `sample_identifier` holds Sample ID. The Bio-Research plugin's instrument-data-to-allotrope skill gives these pairings in its field classification guide for the Vi-CELL BLU.